Attribution is the condition that comes with this free teaching content: it is published under the Open Government Licence v3.0, and its provider has to be credited. A teacher pays nothing to use any of the resources or to adapt them for pupils. These terms apply to Oak National Academy's content and are set out in the Claude marketplace listing for the Oak connector.